A junior developer on a claims team has a running agent session and one sentence from an adjuster to pass along. His draft request body is a bare string, and he is unsure how the text should be wrapped.

With Managed Agents on Amazon Bedrock, text reaches a session as a `user.message` event posted to the beta Send Events endpoint, `POST /anthropic/v1/sessions/{session_id}/events`. The JSON body looks like this:

```json
{"events": [{"type": "user.message", "content": [{"type": "text", "text": "Summarize claim 2291."}]}]}
```

Two arrays are nested here. The outer `events` array lists what to send; it is applied in order and holds at most 1000 events. The inner `content` array carries a `text` block with the adjuster's words. The request tries to start the session's sandbox if none is running. Messages the session accepted are kept if the sandbox does not start, so he should not resend them.